Priya maintains the billing code at a small subscription business. She has a dozen ideas for improving how she works with her AI coding assistant, but only one free afternoon. Her recurring frustration is that she ends up running every change herself to discover whether it works.

If she changes only one habit in Claude Code, it should be verification. Verification means giving Claude a way to check its own output. The Claude Code team at Anthropic calls it the single most impactful practice among its workflow tips and says that anyone adopting just one practice should pick this one.

For Priya, that means building the check into the request. She can ask Claude to test its changes end to end before opening a pull request, or prompt "Prove to me this works" and have Claude diff behavior between `main` and her feature branch.